**Where the Claude Code agent proxy keeps injected secrets**

When Claude Code sessions send requests to approved external services, the agent proxy injects secrets into those requests. The secrets live in agent proxy credentials, and every credential belongs to an agent proxy profile. No secret material reaches the Claude Compliance API's `GET /v1/compliance/activities` feed, since the audit events hold names and settings alone. Deleting a credential removes its secret so that no host can receive it again. Creation is logged as `ccr_agent_proxy_credential_created` and removal as `ccr_agent_proxy_credential_deleted`.